# Design note: why Claude Tag keeps federated addresses exclusive

**Federated agent access** in Claude Tag connects gateways, AWS roles, Google Cloud identities, and authorization servers. Several address rules for gateways and authorization servers concern where a token can be used. A token's audience names the server it is meant for. For an authorization server, the audience is the **Issuer URL** value, or the token endpoint when that field is empty.

**The audience names the receiving server.** An authorization server's token is presented to that server and nowhere else. For that reason, the console accepts an **Issuer URL** only when it is empty or is an HTTPS URL on the token endpoint's host.

**Gateway and server roles don't overlap.** An address that serves as a gateway can't also be an authorization server's token endpoint or audience. If it were both, a token sent to the gateway could be replayed to the server as a grant.

**Each server has its own audience.** If two connected servers shared an audience, a token minted for one would be valid at the other. The dialog therefore rejects a new server whose audience is already another connected server's audience or token endpoint.

**A server is connected once.** An organization can connect a given authorization server a single time, in one bundle, and the dialog checks for an existing connection before it registers anything. More channels get the server when that bundle is applied in more places.

**Unchecked addresses aren't registered.** Both the **Connect a gateway** and **Connect an authorization server** dialogs load the organization's existing connections to look for clashes. When that list fails to load, the dialog says it couldn't check and registers nothing, and the admin closes the dialog and opens it again.